**Q: `forceLoginMethod` is `"console"` in our Claude Code managed settings, yet people still run Code tab sessions in Claude Desktop on claude.ai accounts. Bug?**

That's expected. Setting `forceLoginMethod` to `"console"` in Claude Code's managed settings doesn't prevent local Code tab sessions under a claude.ai account. You can go a step further by setting `forceLoginOrgUUID` in those same settings to Console organization IDs only, and then such sessions won't start. Chat in the app still works with the claude.ai account, though. Closing both gaps means moving the entire app to a third-party (3P) deployment with Claude Console sign-in, which you set up through the Claude Desktop policy on v4.16336.0 or later.